**How `/rewind` treats shell command changes in Claude Code**

`/rewind`, the Claude Code command for rolling back a change, handles shell command effects differently depending on the file's history in the conversation. A file changed only by shell commands Claude ran, such as a package install, is not rolled back. The exception applies to files Claude has already edited with its file editing tools in your conversation: for those, rolling back also undoes changes that shell commands make to the file afterward.